A DevOps engineer runs a small telemetry collector on each developer's laptop and points Claude Desktop at the laptop's own local address. Yet whenever someone works in a Code session on the remote build server over SSH, nothing from that session arrives.

This follows from how `otlpEndpoint` works. That key, in the managed configuration of Claude Desktop on 3P (third-party deployments), sets where OpenTelemetry logs and metrics are sent. Code sessions on an SSH host send to the same collector, so the SSH host must be able to reach the address. If the address is a loopback address, sessions over SSH send nothing to it.

The fix is to set `otlpEndpoint` to a non-loopback collector address and to confirm that the build server can reach it.